**Briefing: validation, duplication and tests in anthropic-sdk-typescript reviews**

REVIEW.md in the anthropics/anthropic-sdk-typescript repository tells reviewers which findings rank as Important and which to leave unreported.

**Requests.** Code that validates, reorders, defaults or drops part of a request the caller built is Important, as is a client-side copy of validation the API does.

**Unknown values.** Code is reported if it fails on an enum member, union variant or field that the SDK version does not know.

**Added checks.** Where the code could go on without it, a new runtime check of an API response (a model's tool input included) is Important, as is a new runtime type check of input the caller's types cover. Robustness, idiom and a clearer error for a value that would fail anyway are rejected as reasons. The rule spares null checks on optional values, values deciding a security or permission question, a tool runner parsing a model's tool input into the tool's declared type, and reads into an error body that may not be an object, where the read would otherwise throw and the fields still pass through as-is.

**Missing checks.** Reviewers neither report nor suggest, as an idiom or for robustness, a missing response check, a missing type check of input the caller's types cover, or missing client-side validation. The security or permission value and the error-body read, under those same conditions, are the exceptions.

**Duplication and tests.** Fixing one copy of logic that exists more than once is Important. So is a behavior change lacking a test that fails before and passes after. A hand-written list of fields, variants or names that generated code also carries is flagged when a missed member would cause a bug and no tripwire test exists.